While checking the month's cash, the finance manager of a small theatre finds a wire charge nobody booked, an invoice entered twice, and a payment sitting in the wrong account. She wants to know whether these will clear by waiting.

They won't. The reconciliation skill in Anthropic's finance plugin, from anthropics/knowledge-work-plugins, places them in Category 2, Adjustments Required: items that need a journal entry to correct. The category covers unrecorded bank charges (bank fees, wire charges, returned item fees), unrecorded interest income or expense from a bank or lender, recording errors (wrong amount, wrong account, duplicates), missing entries where a transaction in one system has no corresponding entry in the other, and classification errors. The action is to prepare an adjusting journal entry to correct the general ledger (GL) or subledger. Her wire charge is an unrecorded bank charge, and the doubled invoice is a recording error.